**The Managed Agents change of 2026-10-14 in the TypeScript Vertex package**

On 2026-10-14, Anthropic's TypeScript package for Google Vertex received an API update that concerned agents in Managed Agents. It shipped in version 0.21.0 of the Anthropic TypeScript Vertex SDK, between 0.20.0 (2026-09-28) and 0.22.0 (2026-10-20). The name that this update added to Managed Agents agents was `execution_identity`.